An amateur choir's secretary, Dafydd, is revising the group's rulebook, which exists as a PDF. Some sentences should stand out, a few need a line beneath them, and two outdated ones should be crossed out.

All of these fall under text markup in the `/pdf-viewer:annotate` command of the PDF Viewer plugin, found in Anthropic's anthropics/knowledge-work-plugins repository. Four text markup types are available: `highlight_text`, highlight, underline and strikethrough. The first, `highlight_text`, finds the text automatically and is marked as the preferred type. For Dafydd's rulebook, `highlight_text` suits the sentences that should stand out, underline supplies the lines beneath, and strikethrough crosses out the outdated rules. Text markup is one of five groups of annotations that the command lists, alongside comments, shapes, stamps and images.